Threshold compaction, which automatically summarizes older context at a token trigger, is in beta for the Messages API on the Claude API. The supported models there are:

- Claude Fable 5.2, 5.1 and 5
- Claude Mythos 5.2, 5.1 and 5, plus Claude Mythos Preview
- Claude Opus 5.6, 5.5, 5, 4.8, 4.7 and 4.6
- Claude Sonnet 5.6, 5.5, 5 and 4.6
- Claude Haiku 5.5